Stage managers at a community theater get rehearsal call sheets from a scheduling tool built on Claude. The sheets are printed and pinned to a door, so they must use the house's plain-text layout. The developer assumes that only JSON can be pinned down reliably and is about to write a converter.

A converter is unnecessary. A prompt can define Claude's output format with JSON, XML or a custom template, and a precise definition leads Claude to follow every formatting element required. The house layout can go straight into the prompt as a custom template:

```text
Write the call sheet in exactly this format:

SHOW: Title
DATE: Day, Month 00
CALLS:
- 00:00 | Name | Scene
NOTES: One sentence.
```

If the tool later needs JSON that follows a schema, structured outputs is the feature to use, unless more flexibility is needed than a schema allows.